The `auth` field of Create Bundle Credential, the beta Claude API endpoint that adds a secret to a Claude Tag Bundle, sets how the credential authenticates. It accepts four values of `type`: `bearer`, `basic`, `gcp_service_account_key` and `oauth2_jwt_bearer`. Seven other credential types exist and are managed in claude.ai: `anthropic_oidc`, `aws_sigv4`, `body_param`, `mcp_oauth`, `oauth2_authorization_code`, `oauth2_client_credentials` and `gcp_iap`.